After a long weekend, Priyanka, an IT administrator at a shipping company, learns that a colleague may have switched the organization's JIT provisioning setting in Claude. She wants to know when it changed and which way it was set.

Claude Enterprise audit logs answer this with the `org_jit_toggled` event, written when JIT for the organization is toggled. Its `event_info` column holds `jit_provisioning_enabled`, showing whether the feature is enabled. The event has no entity type and was added on 2024-09-04.

Audit logs exist only for Enterprise organizations. If Priyanka is an Owner or Primary Owner, she opens Organization settings > Data and Privacy and clicks "Export logs", which gathers the past 180 days. She then filters the `event` column for `org_jit_toggled`, reads `created_at` for the time, and checks `actor_info` for who acted, if that information is available.